**Checking the outcome of a marketplace plugin scan**

Three values describe how a run of Anthropic's plugin policy scan ended: `pass`, `fail` or `skipped`. They are reported in the output named `result`. To learn which plugins did not pass, a workflow reads `failed`, a JSON array listing the name of each plugin with `passes:false`. Both come from the `scan-plugins` GitHub Action in anthropics/claude-plugins-community, which also emits full verdicts in `scanned`.